The roadmap in the Model Context Protocol (MCP) release cycle is proposed by the Core Maintainers during planning, according to SEP-3398 (accepted 2026-10-14). They collect feedback from maintainers and Working Groups and then publish priorities that cover a six-to-twelve-month horizon. Planning also identifies dependencies across Working Groups and SDKs. Being included on the roadmap gives a proposal review priority, but it guarantees neither acceptance nor a place in any particular release.